# Glossary: terms for the computer use toolset

**Computer use tool.** A Claude API feature that lets Claude take screenshots and operate a mouse and keyboard on a desktop that your application runs. It is not currently offered in Claude Managed Agents.

**Toolset entry.** The object in the `tools` array that switches the feature on. Its one mandatory field is `type`, set to `computer_toolset_20260801`. Three more fields may be added: `configs`, `cache_control` and `allowed_callers`. The last of these accepts `["direct"]` and nothing else. The entry follows client toolset rules that also govern the browser use toolset.

**Member.** One of the 17 actions that the entry supplies, such as `screenshot`, `scroll`, `key` or `zoom`.

**`configs`.** An object of settings whose keys are member names. A member that isn't listed stays at its defaults.

**`enabled`.** The setting in `configs` that decides whether a member is offered. It starts as `true` for every one of the 17.

**`defer_loading`.** The other per-member setting, used with tool search. It starts as `false`.

**Member call.** A `tool_use` block that has an `id`, names the member in `name`, carries `"toolset_name": "computer"`, and holds only that member's parameters in `input`. This one presses Tab four times:

```json
{
  "type": "tool_use",
  "id": "toolu_01Sb4g7TkY9wLu3pX6zM8eQc",
  "name": "key",
  "toolset_name": "computer",
  "input": { "text": "Tab", "repeat": 4 }
}
```

**`toolset_name`.** The field that marks which toolset a call belongs to. It matters most when the browser use tool is declared in the same request, because both toolsets have members called `screenshot` and `key`.

**Browser use tool.** A separate toolset intended for work that never leaves webpages. Declared beside computer use, it runs independently and has a coordinate frame of its own.